The VideoDB connector for Claude, according to its marketplace listing, answers questions about videos and summarizes them, and it backs those answers and summaries with playable clips of the relevant moments. It also analyzes scenes, actions and on-screen text shot by shot. The listing states that this analysis extends to videos without speech.